The clinical-trial-protocol skill in Anthropic's anthropics/healthcare repository assesses clinical hold risk for an IND (investigational new drug application) per 21 CFR 312.42, using six factors. Five rate as high risk: a novel mechanism of action with limited precedent, unresolved preclinical toxicology signals, animal studies inadequate for the proposed dose or duration, CMC concerns (manufacturing, stability or quality issues), and a study design with unsafe dose escalation or inadequate monitoring. The sixth factor, a vulnerable, pediatric or critically ill patient population, rates as moderate-to-high risk.